**Worked example: matching a shop owner's two tasks to the loops in "AI Fluency for small businesses"**

Suppose a shop owner has two jobs in mind for an AI tool. One is a piece of research that will inform a business decision, and the other involves working with customer data. The Claude Academy course "AI Fluency for small businesses" prepares the owner for both through the 4D Framework, whose four interconnected competencies are Delegation, Description, Discernment, and Diligence. The course pairs them into two loops.

**Before either task.** The owner learns to recognize what generative AI is capable of and where it falls short. Hallucinations and knowledge cutoffs are among the limitations covered, and the purpose is to set realistic expectations for business use.

**The research task.** This job matches the Description-Discernment loop, which the course applies to real research. The owner practices crafting an effective, context-rich prompt and then critically evaluates the research the AI produces. That evaluation comes before any action is taken on the results.

**The customer data task.** This job matches the Delegation-Diligence loop, which the course applies to working with customer data. The owner practices responsible data handling, including data hygiene and privacy safeguards for the times when sensitive business information is shared with AI tools.

Across the two jobs the owner has used all four competencies: Description and Discernment for the research, and Delegation and Diligence for the customer data.